**Q: What would I even test for a Zoom server-to-server token function? Are there sample tests somewhere?**

The Zoom plugin's guide "Backend Automation with Server-to-Server OAuth" (anthropics/knowledge-work-plugins) includes two tests for `getZoomToken()`, its function for fetching and caching the access token. The first checks that the acquired token matches a pattern of three dot-separated segments:

```javascript
const token = await getZoomToken();
expect(token).toMatch(/^[A-Za-z0-9_-]+\.[A-Za-z0-9_-]+\.[A-Za-z0-9_-]+$/);
```

The second calls the function and then confirms that Redis holds a value under the key `zoom_s2s_token`:

```javascript
await getZoomToken();
const cached = await client.get('zoom_s2s_token');
expect(cached).toBeTruthy();
```

Both tests sit in a `describe` block named `'S2S OAuth'`. Together they cover the shape of the token and the caching step.